What should the recap prompt say? A developer asks this while building a wedding-planning assistant on Claude Opus 5 that has calendar and vendor-search tools and chats with couples for months.

The assistant uses threshold compaction, in beta on the Messages API with the `compact-2026-01-12` header, so the API writes a summary of older context when input tokens reach the trigger. Because the requests carry `tools`, Claude Opus 5 may occasionally call a tool at that step and return a `compaction` block with `content: null`. Setting the compaction `instructions` to a prompt like this one prevents it:

```text
Summarize the transcript inside <summary></summary> tags. Include relevant information in the summary for continuing the task in the next context window. Do not call any tools while writing this summary; respond with text only.
```

The prompt names the output tags, asks for what the next context window needs, and rules out tool calls explicitly. It cannot be applied to a message thread, which doesn't accept `instructions`.